One shared library at a cycling tour operator wraps all Claude calls, and different teams point it at different services. Its maintainer wants to add an option that asks for the model to run in the US, and needs to know which backends should receive it.

The option corresponds to `inference_geo`, the request parameter that selects `"us"` or `"global"` for model inference on Claude 4.6 and later models. Three platforms accept it:

- the Claude API (first-party)
- Claude Platform on AWS
- Claude Models on Google Cloud (Anthropic managed)

It isn't available through the OpenAI SDK compatibility endpoint, so a team using that route would move to `POST /v1/messages` to get it. The parameter is also not applicable on Amazon Bedrock, Claude Models on Google Cloud (Google managed) or Claude in Microsoft Foundry, and the library should omit it for those.